**Q: Broadcast streaming in the Zoom Video SDK for Windows uses separate callback classes for audio and video, right?**

Yes. The Windows API reference in the partner-built Zoom plugin, part of Anthropic's knowledge-work-plugins repository, names `IZoomVideoSDKBroadcastStreamingAudioCallback` as the broadcast audio callback and `IZoomVideoSDKBroadcastStreamingVideoCallback` as the broadcast video callback. Those two make up half of the streaming group. The remaining pair are `IZoomVideoSDKBroadcastStreamingController`, the broadcast controller, and `IZoomVideoSDKBroadcastStreamingViewer`, the broadcast viewer. All four names begin with `IZoomVideoSDKBroadcastStreaming`, which sets them apart from `IZoomVideoSDKLiveStreamHelper`, the helper class for RTMP live streaming.